An HR software team wrote a tool to tidy Claude's plugin list for Slack. Adding a plugin returned `403`, so they tried sending a shorter list, and that failed identically. Reading the list works.

The error code explains it. The tool uses the Claude Tag API (beta, Claude Enterprise organizations only) to change a Bundle, Claude Tag's set of instructions, repositories, plugins, credentials, and domain entries. A Claude organization with a restricted compliance configuration, such as zero data retention, gets `403` with `compliance_configuration_restricted` on every Bundle `POST`. Whether the request adds or only removes makes no difference, and the restriction checks don't apply to reads.

An organization that uses a customer-managed encryption key can also receive this code when adding, so the code alone doesn't settle the cause. Reshaping the request won't help under a restricted configuration. The Anthropic account team can say what the organization can change.